**MCP tunnels: the note attached to the ZDR status**

MCP tunnels on Claude Platform, which reach private Model Context Protocol (MCP) servers from a workspace, have the zero data retention (ZDR) status "Not eligible." The detail recorded next to that status reads "Research preview." It then points to the Security model part of the "MCP tunnels on Claude Platform" page for two topics: the data-flow boundary and subprocessor details. Cloudflare, which provides the outbound transport, acts as a subprocessor for this research preview.